Viktor has added the Tasks extension to his video studio's Model Context Protocol (MCP) server. The code is finished, but the server's description of itself still lists only its tools, so nothing tells a client that the add-on is there.

The declaration goes in `ServerCapabilities`, the object in the MCP 2026-07-28 schema that describes what a server supports. Its optional `extensions` field maps extension identifiers to per-extension settings objects. The identifier for Tasks is `io.modelcontextprotocol/tasks`, so Viktor adds:

```json
{
  "extensions": {
    "io.modelcontextprotocol/tasks": {}
  }
}
```

The empty object indicates support with no settings. He writes the key in full, because extension keys MUST follow the `_meta` key naming rules with a mandatory prefix; a bare `tasks` would break that rule. The `extensions` entry sits beside his existing `tools` entry in the same object.